**Is this InvokeModel payload missing something?**

*A colleague handed me JSON for Claude on Bedrock with just three keys and no model name. I assumed it was truncated and was about to add `"model"`.*

It's complete as it stands. In a cURL InvokeModel request to Amazon Bedrock's `bedrock-runtime` endpoint, the model ID is part of the URL path. For the US regional endpoint with `us.anthropic.claude-opus-5-6`, the URL is:

```
https://bedrock-runtime.us-west-2.amazonaws.com/model/us.anthropic.claude-opus-5-6/invoke
```

The body holds `anthropic_version`, `max_tokens` and `messages`:

```json
{
  "anthropic_version": "bedrock-2023-05-31",
  "max_tokens": 1024,
  "messages": [{"role": "user", "content": "Hello, world"}]
}
```

Changing the model or its routing prefix therefore means editing the segment between `/model/` and `/invoke`. The hostname's region, `us-west-2`, is one that the `us.` prefix covers.